A freelance developer, Bram, needs his Zoom bot to distinguish "I got in" from "the person I represent hasn't arrived yet." The Meeting SDK Bot (Linux) guide in the partner-built Zoom plugin (anthropics/knowledge-work-plugins) makes that distinction inside the SDK callback `onMeetingStatusChanged`.

```cpp
void onMeetingStatusChanged(MeetingStatus status, int iResult) {
    std::lock_guard<std::mutex> lock(callbackMutex);

    if (status == MEETING_STATUS_INMEETING) {
        joinSuccessful = true;
        callbackCV.notify_one();
    } else if (status == MEETING_STATUS_FAILED) {
        if (iResult == MEETING_FAIL_OBF_OWNER_NOT_IN_MEETING) {
            ownerNotPresentError = true;
        }
        joinSuccessful = false;
        callbackCV.notify_one();
    }
}
```

A status of `MEETING_STATUS_INMEETING` counts as a successful join. On `MEETING_STATUS_FAILED`, the code inspects `iResult`. If it equals `MEETING_FAIL_OBF_OWNER_NOT_IN_MEETING`, the owner is absent, meaning the user whose OBF ("on behalf of") token the bot uses has not entered. Setting `ownerNotPresentError` lets Bram's join loop recognize that case and retry.